**Q: Is leaving `allowedEgressHosts` out the same as setting it to `[]`?**

Not always. In Code sessions of Claude Desktop on third-party (3P), an unset egress allowlist can behave differently from an empty one, depending on how the configuration is delivered. From the Enterprise Admin Console, a bootstrap server, or a managed source such as an MDM profile, an unset key turns on Claude Code's sandbox. With only the local configuration file, an unset key doesn't turn it on by itself, whereas `[]` turns it on with no host allowed.

The two share one limit. Neither an unset key nor an empty list restricts shell commands where Claude Code's sandbox doesn't run, such as on Windows.